Release notes "can't tell you which changes matter for your org," according to Anthropic, even though a rollout plan depends on knowing what has changed and what matters most. The company tied this gap to its pace, stating that Claude ships every month across four areas: chat, Cowork, Claude Code and the Claude Platform. These statements introduced the webinar that Anthropic called "Claude Rearview Roadmap Review: December 2026".